# Worked example: adding a refresh token to a Sign in with Claude app

A web app already signs users in with Claude (beta) and requests the scope `openid email`. The team wants to obtain a new ID token later without routing the user through Claude again. A refresh does that, and it needs a refresh token.

**Configure the app.** A developer opens the app's **Permissions** tab and turns on **Offline access**.

**Change the scope.** In Step 1 of the flow, the authorization request, `offline_access` joins the existing scopes:

```python
"scope": "openid email offline_access",
```

The user sees the effect on the approval page, which now asks whether the app may keep this access without another sign-in.

**Keep the token.** Step 3 exchanges the code and code verifier for tokens. Its response now also includes `refresh_token`, and the back end holds on to it.

**Store it with the user.** Step 5 creates or links the account. At that point the back end saves the refresh token alongside the user's `sub` claim. Suppose that a user named Priya signed in last month and signs in again today. Her record already has a refresh token, so today's token overwrites the older one.

**Know who can end it.** The refresh token belongs to a sign-in connection. Both parties can end that connection: the app on its side and Priya on hers.